**Q: Our Claude Tag session runs fine in our Claude Code self-hosted environment, but Claude isn't using our Claude Tag bundles. We only deployed runners. What's missing?**

You need a self-hosted Agent Proxy. Claude Tag sessions can run in Claude Code self-hosted environments, but Claude can use Claude Tag bundles in those sessions only through that proxy. Runners, the programs that execute sessions on your hosts, aren't sufficient for bundles.

The self-hosted Agent Proxy runs in your network and adds saved credentials to sessions' requests. It is in public beta, needs Claude Tag, and sends request details to Anthropic. Self-hosted environments are also in public beta, on Team and Enterprise plans.